The email-sequence skill in Anthropic's Marketing plugin gives Claude three instructions for when a marketing automation tool or CRM, such as HubSpot or Marketo, is connected. Claude should reference lead scoring data to inform segmentation and exit conditions, which are the rules that remove a recipient from the sequence. It should use lifecycle stage data to tailor messaging per segment. It should also note how to set enrollment triggers based on CRM properties or list membership.